**Pricing for Claude Code Analytics API calls**

*I'm new to this. If I pull a few months of daily reports from the Claude Code Analytics API, how much will those requests add to our bill? The response mentions a cost field.*

The requests add nothing, because calls to the Claude Code Analytics API are free. That includes a multi-day backfill, where you make a request for each day plus any additional pages.

The cost field you noticed describes something else. `estimated_cost.amount`, found in each `model_breakdown` entry, is the estimated cost of the Claude Code usage being reported for that model, in cents USD. It isn't a charge for the analytics request. You do need Admin API credentials to make the calls, such as a Console Admin API key.